**An action waits for approval or never runs**

If an action in a Claude Desktop on 3P session stalls until a user approves it, or doesn't run at all, one cause from February 16, 2027 onward is a missing review. Claude Code's built-in safety check, which covered actions that the model provider didn't review, ends on that date. Nothing changes for sessions whose actions the provider does review. The outcome applies to actions that need a review in Auto mode and don't get one.